**A car dealership chat with a quality dial**

A used-car dealer's chat keeps reasoning off for speed, but turns a quality dial: up for financing comparisons, down for small talk. On Claude Sonnet 5.5 with `thinking: {"type": "between_tools"}`, both moves produce 400 errors from the Claude API.

The dial is effort, and some Claude models limit it when thinking is off through `"disabled"` or `"between_tools"`. First, `xhigh` and `max` return an `invalid_request_error`. Second, changing effort mid-conversation fails:

```text
messages.N: output_config.effort 'low' differs from the 'high' in effect before it; effort cannot change when thinking is disabled on this model. Use effort 'high', or enable thinking.
```

The `messages.N:` prefix gives the position of the message that set the new level. To keep thinking off, the developer picks one effort level, `high` or below, and holds it for the entire conversation.